# Troubleshooting: a vault metadata key is still there after an update

**Applies to:** the Claude API's Update a Vault endpoint, `POST /v1/vaults/{vault_id}`, in the Managed Agents beta. A vault stores credentials for agents.

**Symptom.** A vault has the metadata keys `environment` and `team`. To get rid of `team`, a developer sends the body below, yet `team` survives.

```json
{"metadata": {"environment": "production"}}
```

**Cause.** The `metadata` body parameter does not replace the stored map. It is a patch, and any key left out of the request is preserved. Omitting `team` therefore kept it.

**Fix.** Name the key and give it the value null, which deletes it. A string value in the same patch upserts its key, meaning that the key is added when new and overwritten when it exists.

```json
{"metadata": {"environment": "production", "team": null}}
```

**Verify.** The call returns the vault as a `BetaManagedAgentsVault` object, so look at its `metadata` field. Anthropic's example 200 response shows seven fields: `id` (for instance `vlt_011CZkZDLs7fYzm1hXNPeRjv`), `type` set to `"vault"`, `display_name`, `metadata`, `created_at`, `updated_at`, and `archived_at`, which is null there.

**Related question: must the name be resent?** No. The endpoint has two body parameters, `display_name` and `metadata`, and each one is optional, so a metadata cleanup can go without a name. When a script does include `display_name`, whose type is string or null, check the length of the string first: the vault's updated human-readable name has to be between 1 and 255 characters.